**Q: I assumed that when I update a Slack workspace's Claude Tag settings, I have to resend everything or the missing fields get wiped. Is that right?**

No. The Claude API's beta Update Slack Workspace endpoint (`POST /v1/organizations/claude_tag/slack_workspaces/{id}`) performs a partial update, so any setting you leave out of the request stays unchanged. Clearing is a separate, explicit action: send the setting as null, and the workspace's stored value is cleared so that the workspace inherits the setting. This body shows the three cases:

```json
{
  "settings": {
    "enabled": true,
    "instructions": null
  }
}
```

Here `enabled` is set to true, `instructions` is cleared and therefore inherited, and every setting not named is untouched.